Typing @ in a chat or task in Claude Desktop on 3P can bring up files from the user's own Box or Google Drive, once an administrator has turned the feature on in version 20.12914.0 or later. Whatever follows the @ reaches Google Drive or Box while the message is still unsent. Box needs its own server in `managedMcpServers`, and Drive needs Google's Drive server, directly or behind a gateway. The switch is **Let members add files with @** in the Enterprise Admin Console, where HIPAA-ready organizations see no effect from it. Its key is `mcpFileMentionsEnabled`, which stays off until set to `true`.